One passing signal isn't enough to go live with Enterprise Frontier Safeguards (EFS, beta) on Claude Models on Google Cloud (Anthropic managed). New objects under `safeguards-data/slab/` are Sealed Safety Data and don't vouch for Transcripts or Safety Cases. A second look is needed in the Claude Console, where **Cases, transcripts** for the workspace must show your bucket. Allow 10 minutes from the first new object as well, and consult the Anthropic account team if another workspace already sends data to the bucket. These steps form part three of setup, "Check your setup".